**Q: Ruby, Claude, raw schema request went through. How do I get the fields out?**

Find the text block, then parse it. When you send a plain JSON schema through `output_config` (structured outputs) with the Claude Ruby SDK, the schema-shaped JSON arrives as the text of a content block.

```ruby
text = response.content.find { it.type == :text }.text
contact = JSON.parse(text)
p contact
```

Two details matter. The block's type is the symbol `:text`, so compare against the symbol and not the string `"text"`. Going the other way, `JSON.parse` hands back a hash whose keys are strings, so write `contact["name"]`. For a contact-extraction request to Claude Opus 5.6, `p contact` printed:

```text
{"name" => "John Smith", "email" => "john@example.com", "plan_interest" => "Enterprise", "demo_requested" => true}
```